# What the `anthropic_skill` data source reports

In Terraform, a data source reads an existing object and exposes its properties. The `anthropic_skill` data source of the Anthropic Terraform provider, which is public beta software, does this for a skill. It exposes six read-only attributes: `created_at`, `display_name`, `id`, `latest_version_id`, `source` and `updated_at`. The `id` uniquely identifies the skill and `source` says where it comes from. The other four describe its timing, its label and its newest version.

**Timing.** Two Strings record the skill's history. `created_at` gives the moment when the skill was created and `updated_at` the moment when it was last updated, each as an ISO 8601 timestamp.

**Label.** For human readers there is `display_name`, a label that fits on a single line and runs to a maximum of 255 characters. A Skill created without one still has a value, because the label is then derived from the `name` in the SKILL.md frontmatter. Display names are not unique, so two Skills can carry the same one.

**Newest version.** A Skill holds at least one Skill Version, and `latest_version_id` contains the ID of the newest. When a reference says `latest`, this is the version that it resolves to.

Both `display_name` and `latest_version_id` are documented as always set, for different reasons. The first has a fallback, the frontmatter `name`, for cases where it was omitted at creation. The second is guaranteed by the structure of a Skill, which never has fewer than one version.